**Q: Under what circumstances does a staircase search over Claude tiers and effort levels discard the wrong configuration?**

When a higher tier fails to beat a lower one at the same effort. The walk rests on two regularities. First, within a tier, more effort costs more, which held in every row of both measured programs. Second, at fixed effort, quality rises with tier, which held in every measured pair. The second carries the load: where it bends on your workload, the walk mis-prunes, cutting cells it should have kept. State that assumption explicitly in your search plan. The registered confirm, a confirmation step committed to in advance, exists partly to catch this failure, so keep it in the plan.